**How claude.ai plugin changes reach your terminal**

After you or your organization turn a plugin off on claude.ai, Claude Code removes it from your terminal setup during its next startup check; newly enabled and updated plugins are downloaded in that same pass. The pass happens in the background, a single time per launch, in terminal sessions signed in with your claude.ai account. Versions earlier than Claude Code v2.1.273 don't support it. This startup pass is the terminal sync for synced plugins.